**File bytes versus file metadata in Rust**

Code that needs the actual bytes of a file wants a `ByteStream`, served by `GET /v1/files/{file_id}/content`; the Anthropic Rust SDK method is `client.files().download`, with `FileDownloadParams`. Code that needs only the record about the file wants `FileMetadata`, served by `GET /v1/files/{file_id}`; here the method is `client.files().retrieve_metadata`, with `FileRetrieveMetadataParams`. Note that the files accessor has no method called plain `retrieve`.

```rust
// params: FileDownloadParams
client.files().download(params).await // ByteStream
```